An accounting firm's IT administrator has attached an invoicing server to a Managed Agents agent and written no approval rule for it. Before applying the change, she wants to know which rule its tools will fall under.

They fall under `always_ask`. In the `anthropic_beta_agent` resource of the Anthropic Terraform provider, an `mcp_toolset` entry configures the tools of one MCP server, and `tools.mcp_toolset.default_config.permission_policy` is the default permission policy for those tools. When it is left out, it defaults to `always_ask`. That differs from `agent_toolset_20260401`, whose `default_config.permission_policy` defaults to `always_allow`, and from `tools.custom`, whose policy also defaults to `always_allow`.

If she prefers another rule for the whole invoicing server, she has to set it herself:

```terraform
tools = [{
  mcp_toolset = {
    mcp_server_name = "invoicing"
    default_config  = { permission_policy = { always_allow = {} } }
  }
}]
```